**I've just installed Product Tracking Skills and there are a lot of commands. Which order am I supposed to run them in?**

The skills in Product Tracking Skills, a plugin in the Claude plugin marketplace, follow a structured lifecycle. For the initial instrumentation, the sequence is:

```
/product-tracking-business-case
/product-tracking-model-product
/product-tracking-audit-current-tracking
/product-tracking-design-tracking-plan
/product-tracking-generate-implementation-guide
/product-tracking-implement-tracking
```

In words, you justify the work, model the product, audit the tracking you already have, design the plan, get SDK-specific guidance, and finally generate the code. The seventh skill, /product-tracking-instrument-new-feature, sits outside that initial run. You use it later, as the product evolves, to update the tracking plan when features ship or change.